**Pushing Claude for Intune or letting employees install it**

On company-owned iPhones and iPads enrolled in Intune, an admin can either push Claude for Intune (the managed version of Claude for iOS) automatically or let employees pick it up in Company Portal. Either way the app is added in Intune as an iOS store app, and both user groups and device groups are accepted. Automatic installation comes from the Required assignment, while self-service installation comes from Available for enrolled devices.